**Connecting Kemory and fixing a broken connection**

Missing `kemory_*` tools, an unauthorised MCP (Model Context Protocol) server, or context injection that has gone silent are the three symptoms one skill in the Kemory Plugin is written to diagnose. The same skill handles the first connection to Kemory once this Claude marketplace plugin for cross-session memory has been installed. Both tasks belong to the skill called `kemory-setup`.